**Things (AppleScript)** is a Claude Desktop Extension for the Things personal task manager, and it includes three search tools: `search_todos`, `search_advanced` and `search_items`. A further tool, `show_item`, is also part of the set. These four are among the 21 tools named on the extension's Claude marketplace listing, and the integration with Things runs through AppleScript automation.